**Q: How does `/research-equity` measure stock performance?**

In the LSEG Financial Analytics Plugin, the `/research-equity` command assesses price performance by calling the tool `qa_historical_equity_price` for one year of history. It then has Claude compute four figures: YTD (year-to-date) return, 1Y (one-year) return, the 52-week range and beta. This is step 4 of the workflow. A separate step afterwards uses another tool, `tscc_historical_pricing_summaries`, to look in more detail at recent price action. The finished research note includes price performance alongside consensus estimates, historical financials, valuation metrics, the macro backdrop and the investment thesis summary.